Before starting each agent run, a Java service for a farm-equipment dealer gathers the GitHub projects that the job involves into one collection. Its author wants to know what type the elements of that collection should have.

For Claude Managed Agents, each repository is first described with the beta class `BetaManagedAgentsGitHubRepositoryResourceParams`. Each description is then wrapped with `SessionCreateParams.Resource.ofGitHubRepository(...)`, which makes it a session resource, meaning something attached to one run of the agent. `List.of(...)` collects the wrapped values.

```java
import java.util.List;

var frontend = BetaManagedAgentsGitHubRepositoryResourceParams.builder()
    .url("https://github.com/org/frontend")
    .mountPath("/workspace/frontend")
    .authorizationToken("ghp_your_github_token")
    .build();
var backend = BetaManagedAgentsGitHubRepositoryResourceParams.builder()
    .url("https://github.com/org/backend")
    .mountPath("/workspace/backend")
    .authorizationToken("ghp_your_github_token")
    .build();

var resources = List.of(
    SessionCreateParams.Resource.ofGitHubRepository(frontend),
    SessionCreateParams.Resource.ofGitHubRepository(backend));
```

The list describes the repositories for one session. For the exact builder method that accepts it, he should check the Java SDK repository instead of guessing from another language's SDK.